**Does "Require this organization in Claude Desktop" lock out the old organization?**

*I turned that toggle on in the Enterprise Admin Console, so I assume nobody can sign in to our old Claude Enterprise org from the desktop app anymore.*

That assumption goes too far. In a move to Claude Desktop on a third-party provider, **Require this organization in Claude Desktop** makes people who belong to both the Claude Enterprise organization and the console organization switch, but it doesn't enforce sign-in.

Enforcement comes from `forceLoginOrgUUID`, the key in a machine-level managed profile that limits which organizations users can sign in to in Claude Desktop. After the last wave of users has moved, remove your Claude Enterprise organization's ID from it. Leave the ID in place for users who are keeping Claude Enterprise.